Rafael keeps the volunteer roster for a food bank, and the names live in a Make data store. He wants to add new volunteers, correct a few entries and perhaps set up a second store for drivers, all while working in Claude.

The Make plugin for Claude splits this work into two groups of five tools. One group acts on the data stores themselves:

```
data-stores_list
data-stores_get
data-stores_create
data-stores_update
data-stores_delete
```

The other acts on the records inside a store:

```
data-store-records_list
data-store-records_create
data-store-records_update
data-store-records_replace
data-store-records_delete
```

By name, a new store for drivers points to `data-stores_create`, while adding and fixing volunteers points to `data-store-records_create` and `data-store-records_update`. The two groups differ slightly: stores have a get tool, and records have `data-store-records_replace` instead.